Identity in SPIRE goes to the calling process after the Workload API attests it. That detail trips up more verification attempts than anything else when teams connect SPIFFE workloads to the Claude API through Workload Identity Federation. A test fetch with `spire-agent api fetch jwt`, typed into an ordinary unattested shell on the host, does not produce a JWT-SVID to inspect. What it returns is the error `no identity issued`.